**I'm new to managing Claude Desktop. Can I give Claude company-wide guidance, like our writing style, and will it be enforced?**

You can supply the guidance, but it is not enforced. On third-party (3P) deployments, the string key `organizationInstructions`, available since Claude Desktop 1.37937.0, appends up to 3,000 characters to Claude's system prompt. Claude is told that these instructions take priority over a user's personal preferences.

```json
{
  "organizationInstructions": "Use British spelling. Keep status updates short."
}
```

Treat the text as guidance that the model follows, which suits something like a house style. It is not an enforced control. Keep the value within the limit, because anything over 3,000 characters is ignored with a configuration error.